**URLs under terminology.hl7.org for FHIR codes**

To build the system URL for an HL7 terminology code system, a FHIR developer appends the system's name to `http://terminology.hl7.org/CodeSystem/`. Appending `observation-category` gives the Observation Category system, `condition-clinical` gives Condition Clinical, and `condition-ver-status` gives Condition Verification Status. The suffix `v3-ActCode` gives the v3-ActCode system, which supplies values such as `AMB` for `Encounter.class`. These four URLs appear in the coding systems table of the fhir-developer skill in Anthropic's Claude for Healthcare plugin.